Predicting high-performing trial sites and answering how-to questions about Medidata products are the two main things a Medidata customer can do from Claude. These use cases are named Site Ranking and Platform Help, and both belong to the Medidata connector in Claude. Any Medidata platform user can use Platform Help, while Site Ranking requires an Intelligent Trials/Study Feasibility subscription whose access matches the query. The set is expected to grow, because Medidata intends to keep adding functionality on a regular basis.